**The `server` block that Anthropic federation relies on**

The `server` block in SPIRE Server's `server.conf` carries three settings that matter when SPIRE workloads authenticate to the Claude API with Workload Identity Federation:

```text
server {
    trust_domain         = "prod.example.com"
    jwt_issuer           = "https://oidc-discovery.prod.example.com"
    default_jwt_svid_ttl = "5m"
    # ...
}
```

`trust_domain` names the SPIFFE trust domain. `jwt_issuer` must be set, and for `discovery` mode it points at the public URL of the OIDC Discovery Provider, the helper that publishes the signing keys. `default_jwt_svid_ttl` gives the default lifetime of JWT-SVIDs, SPIRE's signed JWT identities. The snippet covers only federation-related settings and is not a complete deployment config.